**Observability Agent: which component calls the GitHub API?**

The GitHub MCP server does. In the communication flow diagram for the Observability Agent, from the Claude Agent SDK recipes in Anthropic's claude-cookbooks repository, the server sits between the agent and the GitHub API. The agent sends its request to the server, and it is the server that fetches information from the API and receives the data that comes back:

```
Agent->>MCP: Request data
MCP->>API: Fetch info
API-->>MCP: Return data
MCP-->>Agent: Process results
```

In these lines, `MCP` stands for the GitHub MCP server and `API` for the GitHub API. No message in the diagram passes directly between the agent and the API.